**Q: I look after our Claude Code telemetry. How do I see which agent, skill, plugin or MCP server is behind our cost and token numbers, by its actual name?**

Turn on `OTEL_LOG_TOOL_DETAILS`, one of Claude Code's OpenTelemetry (OTel) settings:

```bash
OTEL_LOG_TOOL_DETAILS=1
```

Claude Code 2.1.273 changed this variable so that, when it is set to `1`, it also includes the real names of agents, skills, plugins and MCP servers on cost and token metrics. The variable already existed before that release; 2.1.273 extended what it covers by adding those four kinds of names to those metrics.